**Q: How does the Zoom plugin's Windows Video SDK example decide how many rows and columns of video to show?**

`VideoCanvasManager::UpdateLayout()` computes them from `totalVideos`, which counts the self window (if there is one) plus all remote windows. In this example from anthropics/knowledge-work-plugins, the method returns early when that count is zero. Otherwise the column count is the square root of the total rounded up, and the row count is the total divided by the columns, also rounded up. Five videos therefore produce three columns and two rows. The parent window's client area, read with `GetClientRect`, is divided into equal cells.

```cpp
int totalVideos = (m_selfVideoWindow ? 1 : 0) + m_userWindows.size();
if (totalVideos == 0) return;

int cols = (int)ceil(sqrt((double)totalVideos));
int rows = (int)ceil((double)totalVideos / cols);

int cellWidth = (parentRect.right - parentRect.left) / cols;
int cellHeight = (parentRect.bottom - parentRect.top) / rows;
```